When an expense report, a form attachment, or a picture upload on a website calls for an image, Claude can do the uploading. It needs two things from you: the image itself and an instruction saying where it should go. This works in Claude in Chrome, the Google Chrome extension for Pro, Max, Ultra, Team, and Enterprise plans, where the capability is named image uploads.